**Q: I'm new to content marketing and my manager mentioned AirOps could help us "build an AI content program." What would that actually involve?**

As AirOps describes it, building an AI content program on the AirOps AI Marketing Platform has three parts. You measure how your brand shows up. You identify key content opportunities. Then you publish content that closes those gaps. The program therefore spans measurement, opportunity finding and publishing, and it doesn't stop at a report. AirOps lists this first among four capabilities of its Claude-powered platform on the Claude Marketplace, alongside third-party placements, amplifying influential voices and channels, and community engagement.